Only three Opus versions appear for browser tasks on Microsoft Foundry (hosted on Azure): Claude Opus 4.8, Claude Opus 5, and Claude Opus 5.5. Claude Platform on AWS and Amazon Bedrock (bedrock-runtime) list those same three and one more for the browser use tool, which gives Claude a browser operated by your application through the Messages API entry `browser_toolset_20260801`. The fourth Opus model, supported on those two platforms and absent from the Azure-hosted Foundry list, is Claude Opus 5.6.